**Q: So if one of the data files is missing, the S&P Global tear-sheet skill stops and refuses to build the document?**

No, it warns and continues. Step 3c of the tear-sheet skill (S&P Global plugin, anthropics/financial-services) comes before document generation. Claude reads each intermediate data file in a separate read operation and prints a verification summary, with lines such as:

```
earnings.txt:        ✓ (populated)
relationships.txt:   ⚠ MISSING
peer-comps.csv:      ✓ (12 rows)
```

The skill calls this a "soft gate." If a file expected for the current audience type is missing or empty, Claude prints a warning, which gives visibility into what data was lost, and then carries on. The tear sheet handles the gaps with "N/A" and by skipping sections.